`IZoomSDKRendererDelegate` is the Zoom Meeting SDK interface that a bot subclasses to process video. The meeting-bots guide in the partner-built Zoom plugin (anthropics/knowledge-work-plugins) derives `VideoRawDataDelegate` from it and overrides `onRawDataFrameReceived(YUVRawDataI420 *data)`. Frames reach that callback in I420, a planar YUV 4:2:0 format, and the frame's dimensions come from `GetStreamWidth()` and `GetStreamHeight()`.

```cpp
class VideoRawDataDelegate : public IZoomSDKRendererDelegate {
public:
    void onRawDataFrameReceived(YUVRawDataI420 *data) override {
        int width = data->GetStreamWidth();
        int height = data->GetStreamHeight();
    }
};
```